**Webhooks owned by the organization, not a workspace**

Some webhook endpoints in the Claude API are owned at the organization level, with no single workspace as their owner. These are called organization webhook endpoints, and the API describes each one with a `BetaOrganizationWebhookEndpoint` object. An existing one is updated under the path `/v1/organizations/webhooks/{webhook_endpoint_id}`. The feature is in beta: it needs the `anthropic-beta: webhooks-2026-10-07` header, it works only after Anthropic enables it for the organization, and HIPAA readiness rules it out.